**Worked example: an internal chargeback configuration**

A platform group runs self-hosted Claude Managed Agents for other teams. It wants session budgets to include running time, it has mapped a model named `acme-sonnet`, and it doesn't want the server to serve its console. The settings file gains these lines:

```yaml
pricing:
  session_runtime_per_hour: "0.20"
  models:
    acme-sonnet:
      input: "3"
      output: "15"
console:
  serve: false
```

**Running time.** `pricing.session_runtime_per_hour` starts at `"0"`, so the hours a session runs add nothing to its cost until you change it. At `"0.20"` US dollars per hour, five hours of running time come to $1. The quotes matter, because every price in the settings file is written in them.

**Token prices.** `pricing.models` sets `input` and `output` in US dollars per million tokens, so `acme-sonnet` costs $3 and $15. The entry is necessary: the ID doesn't start with a known model's ID, and a session with any unpriced model can't be given a budget. The group lists no other models, so those continue at Anthropic's list prices as of the server's release.

**Console.** `console.serve` is `true` by default, which means the server serves the console. The group sets `false`.

**Where each value can live.** Two of the three settings have environment variables, `CMA_PRICING__SESSION_RUNTIME_PER_HOUR` and `CMA_CONSOLE__SERVE`. `pricing.models` can be set only in the file. On the Compose stack, avoid variables for settings that belong in the file unless setup instructions call for one.

On Docker Compose, the group runs `docker compose restart cma-server` and checks that `docker compose ps cma-server` shows `healthy`.